How often an application runs and which model it calls are the main drivers of its monthly Claude API cost. A developer who wants to consume fewer credits can start by matching the model to each task. If the same context is sent repeatedly, prompt caching is the feature to use. For jobs whose results can wait, the half-price option is the Message Batches API.